Graham, a real estate agent, signs in to Claude and lands on a "Confirm it's you" screen asking for a texted code. He never asked for codes, and the last two digits of the phone number shown mean nothing to him.

That screen belongs to two-step verification by text message, which requires a six-digit code after a sign-in with email, Google, or Apple. When it is on and the account holder didn't set it up, or doesn't recognize the number, someone else may have access to the account. Graham should report it to Claude's Support team by clicking the message icon at the bottom right of any Help Center page. He should know the limit of that report as well: even in this case, Support can't sign him in without a code.